A weather-analytics company runs everything on Google Cloud and wants the safety data from its Claude workspace kept in a bucket that it owns, alongside the rest of its infrastructure.

Customer-owned storage on Google Cloud Storage fits. It is part of Enterprise Frontier Safeguards (EFS), in beta on Claude Platform, and it keeps a workspace's Sealed Safety Data in a bucket in your own cloud account. The company holds the bucket, yet its team can't read the Sealed Safety Data inside, so it shouldn't plan reports that draw on that data. Setup goes in three parts:

1. Check your Google Cloud organization policies.
2. Create and test the bucket.
3. Use the Cloud Storage bucket in a workspace.

The team should read up on the third part before it begins the first.